**Can the Prior Auth Review skill be used as is?**

*We'd love to just install Claude's prior auth skill on Monday and go. Is it a finished product, or do we need to do something first?*

Plan on some preparation. Prior Auth Review is a sample skill: it gives you a starting point that you customize for your own use cases. Before using it, be sure to review the README.md file for the skill. If you're adding it in Claude.ai, the setup also has you go through the skill thoroughly and make edits so that it fits your workflow, or your organization's workflows, before you upload the zip file. Its initial checks on a request packet are meant to be verified by a human reviewer.